**Briefing for Approvers: Reading a claude-for-legal Vendor Agreement Review Memo**

This briefing describes the memo that the vendor-agreement-review skill, in Anthropic's commercial-legal plugin (claude-for-legal repository), directs Claude to produce.

**Start at the top.** Under the work-product header sit the review date, the contract value and term, and the company's role, given as Customer. The Bottom line comes next: two sentences saying whether the agreement can be signed and what has to change first. Two rows of 🔴🟠🟡🟢 counts follow, one for legal risk and one for business friction, and then the name of the person whose approval is needed.

**Know the layout.** A Deal-breaker check reads either ✅ Clear or ⛔ Present. Issues by severity are grouped Critical → Low. Favorable terms, Missing provisions and Approval routing come after. A Redline package, which gathers markup-ready language for all proposed changes, is supplied if it was requested.

**Look for a jurisdiction flag.** The team's playbook positions reflect whatever is recorded under `Governing law and venue` in the plugin's CLAUDE.md. A deal under a different governing law, or one with a choice-of-law question, should be flagged in the memo. Rules and enforceability vary materially between jurisdictions, and the analysis may not carry over as written.

**Check citations by tag.** Every statute, regulation or case is labeled by origin. Items retrieved from a legal research connector show `[Westlaw]`, `[statute / regulator site]` or the MCP tool name. Items from the counterparty draft or house files show `[user provided]`. Web-search citations show `[web search — verify]`, and citations recalled from training data show `[model knowledge — verify]`. The two `verify` categories have a higher risk of fabrication, so they come first in any check. The skill forbids stripping or collapsing these tags.